Gideon coordinates training across a retail chain's many departments. He likes the idea of packaging company know-how for Claude, and he asks what Anthropic intended for making such packages easier to build and to hand out widely.

The packages are Agent Skills, folders of instructions, scripts, and resources that Claude loads when needed. When it introduced them, Anthropic said it was working toward two things: simplified skill creation workflows and enterprise-wide deployment capabilities. The stated aim was to make it easier for organizations to distribute skills across teams. At the launch, these were described as work in progress.

Gideon should also know about a later development. In an update dated December 18, 2025, Anthropic said it had added organization-wide management for skills.